Full-resolution inspection of a screen region is available to Claude as soon as `computer_toolset_20260801` is declared, with no flag to switch on. The developer's only decision is whether to withhold it, for example when the environment doesn't implement it. Withholding means adding `"configs": {"zoom": {"enabled": false}}` to the toolset entry, because the capability is the `zoom` member tool and members are controlled in `configs`. An integration carried over from an earlier computer use version has to drop the old switch, `enable_zoom`, which the toolset rejects with an `invalid_request_error`.